**`threading.Lock` per connection ID, and where it stops working**

`threading.Lock` serializes refreshes for a single customer in Anthropic's Python sample for Linked billing, part of Claude Platform OAuth (beta). The sample keeps one lock per connection ID in a `defaultdict` and holds it from loading the stored tokens until the new ones are saved. Its reach is one process. If your service has several replicas, you must supply a lock that all of them share.

```python
connection_locks: defaultdict[str, threading.Lock] = defaultdict(threading.Lock)

# This lock works inside one process only.
with connection_locks[connection_id]:
    tokens = load_tokens(connection_id)
    # ... refresh, then save the new tokens ...
```

`load_tokens()` is your function that reads the secret store.